**My HTTP client timed out halfway through a Claude API request and I never got the response. That's a failed request, so it's free, right?**

Not necessarily. The general rule for Claude API billing is that you pay only for successful API calls and completed tasks, and failed requests aren't charged. A client-side timeout is treated differently, though. If your client disconnects or times out in the middle of a request that was on track to succeed, that request is still charged. What matters is whether the request itself was going to succeed, not whether your client stayed connected long enough to read the result. In your case, if the call was proceeding normally when your client gave up, expect to pay for it.